Priya is a consultant who has just been handed a client's AI agent project. The client expects her to write the agent definitions, get them deployed, check that they work and keep improving them, and she would rather find one tool that follows the whole job than a separate helper for each stage.

Agentforce ADLC is a plugin listed in the Claude marketplace on claude.com that fits this need. ADLC stands for Agent Development Life Cycle, and the plugin covers that cycle for Agentforce: authoring, discovering, scaffolding, deploying, testing, securing and optimizing `.agent` files, which are the files written in Agentforce Agent Script. The listing is at https://claude.com/marketplace/plugins/agentforce-adlc, and it carries an "Add to Claude" link. Each stage on Priya's list, from the first draft to later optimization, falls within the scope the plugin describes.